**`ToolAnnotations` in the Python MCP SDK**

`ToolAnnotations`, imported from `mcp.types` in the Python Model Context Protocol (MCP) SDK 2.4.0 or higher, holds hints that describe a tool to a host. The values below tell the host that the tools only read data and that the data comes from an outside service. A host can then, for example, run them without asking the user to confirm each call. Annotations are hints, not guarantees, and a host should rely on them only for servers it trusts.

```python
from mcp.types import ToolAnnotations

WEATHER_TOOL_ANNOTATIONS = ToolAnnotations(
    read_only_hint=True,
    destructive_hint=False,
    idempotent_hint=True,
    open_world_hint=True,
)
```